**The package server asks for a password**

A postdoc joins an astronomy group whose in-house package server is already saved for Claude Science. The server requires credentials, and she has a token but nowhere obvious to put it.

When a package mirror needs a login, each person adds their own. In the Claude desktop app, she goes to **Science** in the sidebar, or **Settings > Capabilities** if **Science** isn't shown. Under **Package mirror**, she selects **Add** next to **Your login** and saves her username and password or token.

To use a file instead, she adds this line to `.claude-science/conda/.netrc` in her home folder:

```
machine MIRROR_HOST login USERNAME password TOKEN
```

She creates the file if it doesn't exist and makes it readable only by herself. Setup ends with restarting the Claude desktop app.